**Questions and Answers: The "Putting It All Together" Lesson**

*Where is this lesson, and what does it contain?*
It belongs to the AI Fluency for Creative Work course on Claude Academy. Its main parts are a video that runs 12 minutes and an exercise called "Your Personal AI Use Policy".

*Whom does the video follow?*
One illustrator. The video uses that illustrator's work and workflows to demonstrate the course's full analytical flow, which is the path from an articulated practice to documented decisions about AI.

*What should a learner be able to do by the end?*
The lesson names three abilities. One is tracing that analytical flow in full. Another is assembling a personal AI use policy that reflects the learner's specific practice. The third is stress-testing the policy against realistic situations.

*Does the lesson ask learners to compare their views over time?*
It does. The lesson reflection refers learners to their Starting Position Snapshot, which holds their stance and a named concern. Learners identify what has changed in their stance and what has stayed the same. They also decide whether the policy answered the named concern, managed it, or drew a line for it.

*How is the course certificate earned?*
A short assessment comes next after "Putting It All Together". Learners take that assessment to earn their certificate.